An empty or short page does not mean a listing of members' personal preferences is complete. With `limit=20`, for example, the Claude Compliance API can return three rows or zero rows while more remain, since the server caps how much work one request performs. A client that stops there can miss members. On the beta endpoint `GET /v1/compliance/organizations/{org_uuid}/user_preferences`, the correct stopping condition is a `next_page` value of `null`.